Version 1.6.0 of the Anthropic TypeScript SDK, released on 2026-11-05, brought three API features. It added support for signing members of an organization out everywhere. It added an error code for ramp limit errors. Its third addition was a set of error codes for cases where validation of an External Key fails.